`"display": "summarized"` changes what a Claude Messages API response shows and leaves the cost where it was. The setting fills each thinking block with a readable summary of the reasoning Claude did before answering. A request with it and a request without it cost the same. Visibility plays no part in billing, because all thinking is charged as output tokens, including thinking whose text never appears in the response.